**Design note: why the Agent SDK workshop's demo companies overlap**

The guided demo in Anthropic's `anthropics/agent-sdk-workshop` repository (`01-guided-demo`, in Python) has an agent prepare company briefings. The companies are invented. Their records are JSON files matching `mock_data/*.json`, and learners leave those files unchanged.

Three firms are available, each in a different situation:

- **Tinplate Merchant Systems** is a mid-market fintech that is growing fast and has yet to turn a profit.
- **Bucklefern Commerce Holdings** is a mature public company whose growth is slowing.
- **Ironvane Freight Systems** sells supply chain software and recently had a change in leadership.

These records are linked to one another. The CPO who is leaving Ironvane, for example, also turns up in Tinplate's hiring news, so the same person appears in material about two different companies.

That overlap serves the demo's fact-checker, which is a sub-agent, meaning a specialist to which the main agent passes work. A fact-checker needs claims that can be tested against something, and the interlinked data gives it a real item to verify.

Sub-agents enter the demo at Stage 2. The learner turns on the `ENABLE_SUBAGENTS` switch in `config.py`, and from then on the agent delegates to specialists. The specifications for those specialists take the form of `AgentDefinition` specs and can be read in `subagents.py`, the file that goes with Stage 2. A learner who wants to see the link in the data for themselves can compare the Ironvane material with the Tinplate hiring news.